# Decision guide: changing plugins while an Agent SDK session is running

Plugins are local directories that add capabilities to a Claude Agent SDK session. The way to update them without starting a new session depends on the kind of change and on the SDK language.

| Situation | SDK | What to do |
|---|---|---|
| You edited a plugin's skills, commands, agents, or hooks | TypeScript | Call `reloadPlugins()` on the `Query` object |
| You edited a plugin's skills, commands, agents, or hooks | Python | Send `/reload-plugins` as a prompt in the session |
| You want to add another plugin to the session | TypeScript v0.3.301 or later | Call `reloadPlugins()` with the `addPlugins` option |

**For an edited plugin**, TypeScript code calls a method on the `Query` object, which is the object that `query()` returned. The Python SDK doesn't expose an equivalent method, so the `/reload-plugins` prompt takes its place.

**For an additional plugin**, list its directory in `addPlugins`. Each entry is a `{ type: "local", path }` object, and the `path` must be absolute. This option requires TypeScript Agent SDK v0.3.301 or later. In the following code, `q` is the `Query` object:

```typescript
const result = await q.reloadPlugins({
  addPlugins: [{ type: "local", path: "/home/user/plugins/another-plugin" }]
});

console.log(result.plugins.map((plugin) => plugin.path));
```

After `reloadPlugins()` returns, the last line prints the path of every plugin in the session. A list that includes `/home/user/plugins/another-plugin` shows that the plugin loaded. If the path is absent, or if the call rejects, there is a loading problem to investigate.